**Q: New to this. What is Claude Cowork, and how does it get through a really big job?**

Claude Cowork is Anthropic's agentic AI system for knowledge work, built for creating finished work. You give it an objective and it manages the rest, even when the task is large and complex. It breaks a big job into parts that run at the same time. Each part goes to a subagent, which is a separate instance of Claude that completes that one part and reports back. Anthropic says this is how Claude gets through large amounts of information quickly. Claude also sets a plan at the start of a large task and can check its own results against that plan as it goes.